A coordinator at a regional credit union has a finished event flyer in CoDesign, the design-engine plugin from the Claude marketplace. It was drafted in neutral colors, and it now has to follow the organization's official colors, fonts and logo.

CoDesign's `brand` skill is intended for this job. According to the plugin's listing, it is used when applying a brand kit or brand style to an existing CoDesign / CE.SDK design. The listing calls the result "a rules-governed restyle (recolor + refont + logo + treatment by role), not a free-form style change." The coordinator's request fits because it starts from an existing design and follows set brand rules covering color, font and logo. A looser wish, such as making the flyer feel more playful with no brand rules behind it, would be a free-form style change, which falls outside what `brand` is for.